**Code review: a comment about data retention on a Claude Messages API call (Python SDK)**

A pull request adds this call, made with the Anthropic Python SDK:

```python
import anthropic

# Messages API: ZDR eligible for every model, no restrictions
message = anthropic.Anthropic().messages.create(
    model="claude-opus-5-6",
    max_tokens=1024,
    messages=[{"role": "user", "content": "Hello, Claude"}],
)
print(message)
```

**Reviewer's notes**

The request itself is fine. It is a standard call for generating a Claude response, and the Messages API is available for all models, `claude-opus-5-6` among them.

The comment needs a correction because it merges two separate facts. Availability has no model exceptions. Zero data retention (ZDR) eligibility is qualified: the Messages API is eligible, but restrictions apply to Covered Models, the name Anthropic gives to the models that those restrictions concern. The words "no restrictions" drop that condition, and a later reader who changes the `model` value could rely on a statement that is too broad.

The comment should also state its scope. The ZDR eligibility described for the Messages API applies to the `/v1/messages` endpoint and covers standard API calls that generate Claude responses. It should not be read as a statement about other endpoints.

**Suggested replacement**

```python
# Messages API (/v1/messages): available for all models.
# Eligible for zero data retention; restrictions apply to Covered Models.
```

The new wording keeps the unconditional fact on the first line and puts the conditional one, with its condition, on the second.